`memory_store_id` is a required string argument of the `anthropic_beta_bedrock_memory` resource in the Anthropic Terraform provider. Its value is the ID, in the form `memstore_...`, of the memory store in which the memory is created. The argument cannot be updated in place. When its value changes, the resource is replaced, meaning that it is destroyed and re-created.